Marta, a scrum master at a game studio, has two developers on vacation next week, three tickets left over from the last cycle, and an argument brewing over which features are essential. She wonders whether anything in Anthropic's product-management plugin (repository anthropics/knowledge-work-plugins) is meant for a moment like this.

The plugin's sprint-planning skill is. Its description names four occasions for using it: kicking off a new sprint, sizing a backlog against team availability (accounting for PTO, meaning paid time off, and meetings), deciding what is P0 versus stretch, and handling carryover from the last sprint. P0 marks work that must ship. Marta's vacations fall under availability, her leftover tickets are carryover, and the argument is the P0-versus-stretch decision. She starts it with `/sprint-planning` and a sprint name or date range.